`Bash()` permission rules in Claude Code match the whole command line. Because Claude runs a custom skill's script by its absolute path, a rule that names that exact path approves only that script. Placing a wildcard before the path would approve more than the author intends. In the following rule, passed with `--allowedTools`, the `*` appears only after the full path:

```bash
--allowedTools "Bash(python3 /path/to/my-plugin/skills/render-chart/scripts/render.py *)"
```